**Q: If I include a tool in my Claude API request, what makes it actually get called? Do I have to trigger it?**

In a Messages API request with `tool_choice` of type `"auto"`, Claude determines whether to call the tool, based on two things: the user's request and the tool's `description`, the text field in the tool definition that says what the tool does.

As an example, take a tool named `create_calendar_event`, described as "Create a calendar event with attendees and optional recurrence." Sent to `claude-opus-5-6` with a message asking to schedule a 30-minute sync with alice@example.com and bob@example.com, the expected outcome is a call to that tool. You detect the call by checking whether the response's `stop_reason` is `"tool_use"`.